`InstructionsLoaded` is a Claude Code hook event that fires when a CLAUDE.md file or a `.claude/rules/*.md` file is loaded into context. It fires at session start, and it fires again whenever such files are lazily loaded later in the session. A hook on this event is a user-defined handler that Claude Code executes automatically at each of those loads.